Before patching a server, Grace has been messaging colleagues to ask them not to start new Claude coding work on it, because she isn't sure what happens when she stops the service.

The server hosts a runner, the process that executes cloud sessions in a Claude Code self-hosted environment (public beta on Team and Enterprise plans). When the runner receives `SIGTERM`, it stops accepting new sessions by itself. It then begins a graceful shutdown, called a drain, which ends its sessions and runs the `post-session` lifecycle hook.

One flag changes the order of events. With `--defer-shutdown-max-min <n>` set, the runner still stops taking new work at the first signal, but it delays the drain and goes on serving the sessions it holds for up to `n` minutes. That flag requires Claude Code v2.1.238 or later, and Grace's stop timeout must then also cover the delay.